**Q: Data Agent Kit Starter Pack is only for writing BigQuery SQL, correct?**

No, its scope is wider than that. Writing BigQuery SQL notebooks is one part of what the Data Agent Kit Starter Pack plugin covers. Its listing in the Claude marketplace names four kinds of work for its skills:

- architecting complex data pipelines
- transforming data with dbt
- writing notebooks, both Spark and BigQuery SQL
- orchestrating end-to-end workflows across the data ecosystem of Google Cloud (GCP)

The plugin is aimed at data engineers and database practitioners working on Google Cloud, and the listing says each of these tasks can be requested through natural language prompts in the user's preferred coding agent.